**Could the Files API double as a shared drive for our team?**

*Thinking people upload documents to our self-hosted Claude Managed Agents server and colleagues pull them down later.*

No, because a client can't download a file that was uploaded. In the Files API preview on a self-hosted server, the operations on uploads are upload, list, read metadata and delete. An upload is there for the agent to use: when a message refers to the file in an `image` or `document` block, your server adds the file to that session's model requests. What clients can download is different, namely files that an agent writes under `/mnt/session/outputs` in its sandbox. Keep your originals somewhere else if colleagues need to retrieve them.